**Is the retry on another model free in terms of latency?**

*Our dashboard tracks time to first byte on Claude Messages API calls. Since it's all one round trip with `fallbacks`, I expected refused-then-retried requests to be as quick as normal ones.*

One round trip still contains more than one attempt. With server-side fallback (beta), the API first runs the requested model, and runs a fallback model once that attempt is declined. If the refusal comes before any output, your time to first byte includes the declined attempt, so those requests start later.

Sticky routing can help on subsequent turns: for about 1 hour, later requests in the same conversation can go directly to the fallback model, skipping an attempt that's likely to be declined.